Priya wrote a Claude Code mod that shows her team's build status in a small panel. It looks right in her terminal, but a teammate who uses the Desktop app sees nothing, and she suspects the whole mod failed to load there.

A missing drawing doesn't mean the mod is dead: its other hooks still run. When a drawing works in the terminal but not in the Desktop app or VS Code, there are two explanations. Either that app doesn't draw the render site (the place in the interface where the mod draws) or one of the elements, or the session is one in which the VS Code extension draws nothing for mods. Priya's teammate is on the Desktop app, so she looks up her site in the render sites table and her elements in the elements table to see what that app draws.